**Q: My skill already exists. In Go, do I call `client.Beta.Skills.New` again to publish a new version of it?**

No, `client.Beta.Skills.New` creates a skill. Versions have their own beta sub-resource in the Anthropic Go SDK, `client.Beta.Skills.Versions`. Its `New` method takes a context, the skill ID and `anthropic.BetaSkillVersionNewParams`, posts to /v1/skills/{skill_id}/versions, and returns `*anthropic.BetaSkillVersion`. To see which versions a skill has, call `client.Beta.Skills.Versions.List` with the skill ID and `anthropic.BetaSkillVersionListParams`. It sends a GET to that same path and returns `*pagination.PageCursor[anthropic.BetaSkillVersion]`.

```go
// versionParams is your anthropic.BetaSkillVersionNewParams
v, err := client.Beta.Skills.Versions.New(ctx, skillID, versionParams)
if err != nil {
	return err
}

page, err := client.Beta.Skills.Versions.List(ctx, skillID, anthropic.BetaSkillVersionListParams{})
if err != nil {
	return err
}
_, _ = v, page
```